**Reading a `reserialized` diagnosis**

`reserialized` (kind `blocks_modified`) describes small differences spread over many blocks of several types. The Claude API reports it under preserved thinking, the check that the conversation preceding a replayed `thinking` block has not changed. The cause is a lossy round trip through the application's own message model, which alters interior whitespace or number formatting, coerces keys, or trims text. Search the code for `from_dict`/`to_dict`, JSON re-encoding of history, and `.strip()` on content. The remedy is to persist the wire JSON, replay it, and never rebuild messages from domain objects.